Claude's Files API lets a developer upload a file and then reference it in messages. The file must be of a supported type. Downloading files is part of the API as well, and so is expiration, which goes by the name `expires_in_seconds`. For code that was built on `files-api-2025-04-14`, Anthropic provides migration steps. The guide at `https://platform.claude.com/docs/en/build-with-claude/files.md` covers each of these topics.